**Redeploying the CloudFormation template for an EFS bucket**

Deploying the CloudFormation template again doesn't restore Anthropic's access to a customer-owned Amazon S3 bucket once you've deleted the stack that held its IAM roles. This matters if you removed access from a bucket used with Enterprise Frontier Safeguards (EFS, in beta) and later want it back in service. Contact your Anthropic account team before you select that bucket for a workspace.